At a market research agency, Tomás oversees a session in which several agents work in parallel threads. One of them is chasing the wrong company, and he wants to halt that one while the others carry on.

Managed Agents (beta) on the Claude API offers the `user.interrupt` event, which pauses agent execution and returns control to the user. It is sent with `POST /v1/sessions/{session_id}/events`. The optional `session_thread_id` field sets its reach. When the field is present, only the named thread is interrupted, which is what Tomás needs:

```json
{
  "events": [
    {
      "type": "user.interrupt",
      "session_thread_id": "<id of the thread to pause>"
    }
  ]
}
```

Leaving the field out is much broader in his case: every non-archived thread in a multiagent session is interrupted. In a single-agent session, an interrupt without `session_thread_id` pauses the primary thread alone.